**"Assessment file not found" during a prior authorization review**

A user who sees "Assessment file not found - Subskill 1 must be completed first. Return to main menu." has reached the decision stage of a prior authorization review without the assessment that the stage loads. That assessment, stored as `waypoints/assessment.json`, holds the recommendation on which the decision is based. Claude is instructed to show this text when the file is missing. The instruction belongs to the error handling of Subskill 2, Decision & Notification, in the Prior Authorization Review skill from Anthropic's GitHub repository anthropics/healthcare.